To see which workspaces a telemetry destination lists on Claude Platform on AWS, call `GET /v1/organizations/telemetry_destinations/{id}/workspaces`. The IAM action is `ListAccountTelemetryDestinationWorkspaces`, which is account-scoped and needs `Resource: "*"`. Editing depends on the destination's **Workspaces** option. With **Selected**, `POST` on `.../workspaces/{workspace_id}` takes `AddTelemetryDestinationWorkspace` and `DELETE` takes `RemoveTelemetryDestinationWorkspace`, neither of which is blocked by denying `Create*`, `Update*` or `Delete*`. With **All except**, use `UpdateAccountTelemetryDestination`. CloudTrail records the list, add and remove actions as Management events.